**Where to approve and follow a workflow on Desktop**

Following a Claude Code dynamic workflow in the Desktop app means looking in a side pane, because that is where its progress view is displayed; the pane is called Background tasks. A dynamic workflow is a script that runs many subagents while the session stays responsive. Giving the go-ahead for such a run on Desktop happens on a card displaying the workflow's name.